The Primary Owner of a game studio on Claude Enterprise wants the QA testers to have a bug-triage plugin preinstalled, while artists and producers can add it only if they choose. She needs the exact clicks.

Claude Enterprise handles this with group-level availability:

1. In **Organization settings**, go to the **Inventory** tab of **Plugins & skills**, or to the **Plugins** page if that is the layout shown.
2. Open the menu at the end of the plugin's row. **Default access** in this menu is the availability for the whole organization, which she sets to **Available to install**.
3. Select **Group access…**.
4. Choose the QA group and set it to **Installed by default**.

Owners and Primary Owners can do this, as can a custom role with **Libraries** at **Can manage** and **Identity & Access** at **Can view**. Groups come from **Organization settings > Groups**.